Claude for Small Business, a plugin that runs in Claude Cowork, had two kinds of events attached to the update that added its 27 new integrations. Anthropic's announcement of that update said that free workshops in 10 US cities would run through the fall, and that partner webinars would run over the same period.